**A log parser that chokes on some failures**

Yuki wrote a pipeline step that converts the status of each failed Cowork request to an integer before loading it into ClickHouse. Most rows load, but a few crash the conversion.

The cause is the type of the field. Cowork's OpenTelemetry export (Team and Enterprise plans; Claude desktop app 1.1.4173 or later for sessions on a user's computer) logs an `api_error` event when an API request to Claude fails. On that event, `status_code` is the HTTP status code as a string. For errors that are not HTTP errors, the value is the string `"undefined"`.

Yuki has two fixes: store `status_code` in a string column, or test for `"undefined"` before converting. Rows with `"undefined"` can form their own non-HTTP group, where the `error` attribute holds the error message.